An administrator at a mid-sized architecture firm needs different setups for different teams. The in-house developers should have the engineering tool, the marketing staff should be able to search the web, and neither team needs everything the other has. Role-based access controls for Claude Cowork enterprise deployments are built for this. They let admins create groups, assign custom roles, and scope which capabilities each team can use. The capabilities that can be scoped include Cowork, which is for knowledge work, and Code, which is for engineering, along with web search and connectors. The administrator could create one group for developers and another for marketing, assign custom roles, and give Code to the first and Cowork with web search to the second. Anthropic's webinar "Deploying Claude Cowork across the Enterprise — with PayPal" covers these controls in practice.